**Decision guide: delivering the VC++ runtime with a Zoom Windows Meeting SDK app**

A Zoom Windows Meeting SDK app depends on the Microsoft Visual C++ (VC++) runtime libraries. The Zoom plugin's deployment guide, found in Anthropic's knowledge-work-plugins repository and based on SDK v6.7.2.26830, describes two ways to get them onto a user's machine.

**Should the DLLs be bundled, or should users install them?** A developer can ship the runtime DLLs with the app, or can instead require users to install the Microsoft Visual C++ 2019 Redistributable. According to the guide, bundling the DLLs gives the developer more control and ensures compatibility.

**If bundling, what happens to `bin/aomhost`?** The answer depends on the architecture of the build.

- An x64 build has the `bin/aomhost` directory removed.
- An ARM64 build also has `bin/aomhost` removed.
- An x86 build gets the runtime DLLs copied to two places, `bin` and `bin/aomhost`.

**What if the deployed app reports "Missing DLL" errors?** The VC++ runtime libraries were not included. Copying all of the required runtime DLLs to the app directory resolves the errors.

**What if the app runs for the developer but fails on the target machine?** The target machine is missing the VC++ redistributable. Either delivery method fixes this problem, so the developer can bundle the runtime DLLs or make installation of the VC++ 2019 Redistributable a requirement.